**I'm new to the Claude API's organization endpoints. When I ask for a Workspace's member list, where do I say which Workspace I mean? Is it a query string thing like `?workspace=...`?**

It goes in the URL path itself, not the query string. The List Workspace Members endpoint, part of the beta organization area of the Claude API, has exactly one path parameter: `workspace_id`, a string holding the ID of the Workspace. You substitute it into `GET /v1/organizations/workspaces/{workspace_id}/members`. For a Workspace whose ID is `wrkspc_01AbCdEfGhJkLmNpQrStUvWx`, the path becomes `/v1/organizations/workspaces/wrkspc_01AbCdEfGhJkLmNpQrStUvWx/members`. The query parameters on this endpoint (`limit`, `after_id` and `before_id`) control pagination, meaning how the results are split into pages.